Time estimates from Claude Opus 5.6 are rough, and for a task that a developer gives it, they usually assume that the model itself carries out the work. Plans that Claude Opus 5.6 writes might also omit timelines and waiting periods, such as those for a rollout. A developer who needs a timeline should request one explicitly and state who will be doing the work.